"What breaks if we disable long-lived sessions for an hour?" asks the owner of a board-game café's table-reservation app. Guests log in with Claude accounts, and the setting in question is **Offline access** on the app's **Permissions** tab.

For signing in with Claude, a Beta Service that can change, two calls are exposed. Refreshes for existing guests can fail with `invalid_client`, the same error that a failed client assertion produces. Code exchanges fail with `unauthorized_client` when the guest approved a request with the `offline_access` scope before the setting went off.

Both recover when **Offline access** is turned back on. Refresh tokens that were still valid work again, so the app shouldn't delete them on `invalid_client`. The refused exchange doesn't use up the authorization code, and the app can send it again as long as it hasn't expired.